Claude Platform on AWS runs Enterprise Frontier Safeguards (EFS, a beta offering) on storage that you supply. You store your own data there, and your access policies and audit logging govern it. Anthropic deletes prompts and responses promptly once two things have happened: the relevant response has been generated, and the prompts and responses have been written to your bucket.